Steering thinking from the prompt is the Claude API approach for adjusting reasoning on a single turn. Thinking is the work Claude does on a problem before answering. When one turn in a conversation is hard, or one is routine, a developer can use the prompt to steer how much Claude thinks on that turn. Effort is the separate setting that changes how readily and how deeply Claude thinks.